Cloud-platform access to the Admin API follows its own authentication rules. On Claude Platform on AWS and on Claude Models on Google Cloud (Anthropic managed), you use the platform's credentials in place of the usual Admin API credentials, such as a Console Admin API key or an `org:admin` access token. Requests go to the platform's base URL. For Google Cloud, that is the organization-level base URL.